**Q: Telemetry destinations are beta-only in the TypeScript SDK, right? I assume the beta resource still takes care of sending the beta value for me.**

Both assumptions are out of date. Version 1.22.0 of the Anthropic TypeScript SDK, released on 2026-12-16, added support for telemetry destinations outside beta.

The beta telemetry destinations resource changed in that release as well. It stopped sending a beta value by default, its deprecated fields were removed, and it ended up with the same fields as the generally available API. Staying on the beta resource therefore does not preserve the old shape: code that relied on the deprecated fields needs updating when you move to 1.22.0 or later.